**Q: I'm not much of a spreadsheet person, but I've got a pile of survey responses in Google Sheets and a planning sheet I never keep current. Is this the kind of thing Claude's Google Sheets plugin is meant for?**

Yes, both jobs appear among the uses that the Google Sheets plugin's listing in the Claude marketplace names. The listing calls the plugin useful for analyzing survey results and for keeping trackers and planning sheets up to date. It names two more uses: pulling numbers into reports, and asking questions about your data in plain language. The last one suits someone who doesn't work in spreadsheets often, since you can put a question about the survey responses to Claude in ordinary words.